**Questions about sign-in and credential keys in Claude Desktop on 3P**

*Which keys set the provider and the type of credential?*
In Claude Desktop on 3P (third-party), these are `inferenceProvider` and `inferenceCredentialKind`. The other general connection keys are `inferenceSessionLifetimeSec` for the sign-in session lifetime, `inferenceCustomHeaders` for custom inference headers and `userContentRendererUrl` for the artifact preview iframe origin. All five also work with the Admin Console.

*Is the sign-in session lifetime the same key as the helper script TTL?*
No. The credential helper's TTL (time to live) is `inferenceCredentialHelperTtlSec`. Its timeout is `inferenceCredentialHelperTimeoutSec`, and "Re-run helper for silent refresh" is `inferenceCredentialHelperSilentRefreshEnabled`.

*Where do AWS SSO details for Bedrock go?*
The start URL goes in `inferenceBedrockSsoStartUrl`, the SSO region in `inferenceBedrockSsoRegion`, the account ID in `inferenceBedrockSsoAccountId` and the role name in `inferenceBedrockSsoRoleName`.

*What configures Google OAuth for Vertex AI?*
Four keys share the `inferenceVertexOAuth` prefix: `inferenceVertexOAuthClientId` (client ID), `inferenceVertexOAuthClientSecret` (client secret), `inferenceVertexOAuthScopes` (scopes) and `inferenceVertexOAuthLoginHint` (login hint).

*What configures Workforce Identity for Vertex AI?*
`inferenceVertexWorkforceOidc` holds the OIDC (OpenID Connect) identity provider, and `inferenceVertexWorkforceAuthFlow` sets the sign-in flow. The audience is `inferenceVertexWorkforceAudience`. The billing project is `inferenceVertexWorkforceUserProject`, even though the identifier says "UserProject" rather than "billing".